Candidate binder backbones need amino acid sequences, and assigning a few to each backbone, while the target chain stays fixed, usually takes only seconds to a few minutes per batch. That low cost lets the work ride in the same run as backbone generation. The tools are ProteinMPNN or SolubleMPNN from the LigandMPNN code base, applied to an entire batch folder; the results are `sequences/<batch>.fasta` plus a table linking each sequence id to its backbone. In binder-gauntlet (anthropics/life-sciences) this is step 2, sequence design.